File enforcement in Inference hooks (file checks are in beta, for Claude Enterprise) is verified with one upload. About a minute after enforcing begins, upload a file that your rules deny in a chat on claude.ai and see it refused. Avoid plain text and code files, which might get no file check. Then confirm that the AI security server's records show the deny. If the file goes through, look at **Recent errors**, your rules, **Enforce verdicts**, **Mode**, **Requests inspected (%)**, and **Who is inspected**.